**If an engineer works partly inside a claude.ai project and partly in standalone Claude Code sessions, does all their spend go to one cost code?**

Not necessarily. In a Usage and Cost Analytics API report with chat and session tags (beta, for eligible Claude Enterprise organizations), attribution follows where the usage happened. Anything done inside a project counts toward that project's tag value. Anything done outside a project counts toward the value set on that particular chat or session.

Your engineer's project work therefore lands on the project's `cost_code`, and each standalone Claude Code session lands on the `cost_code` value it carries. If those values differ, the spend is split across separate rows of the report.